`storage` and `human_review_exemption` are Enterprise Frontier Safeguards (EFS) features whose state matters for 400 approval errors such as `storage_not_approved` in a workspace with EFS on. If either feature still reads `inactive` after a few minutes, the platform follows the fix for an inactive feature. That fix starts by checking whether the customer was marked as eligible while the platform had only the zero data retention (ZDR) terms. If both features are `active` and refusals continue a few minutes later, the platform asks its Anthropic account team.